**Q: I'm new to the Claude API and my agent has around 50 tools. Do all 50 schemas have to sit in Claude's context on every request?**

No. Tool search exists for this situation: it holds tool definitions outside the context window until Claude requests them.

Setup has two parts. First, mark the tools you want held back with `defer_loading: true`. Second, add a tool search tool, which is what Claude uses to look up the deferred tools. Claude then discovers tools on demand, so the full set of 50 schemas is not loaded at the start. Do both steps together, since the flag defers the definitions and the search tool provides the way to find them.